Several nightly spreadsheets land in one folder, and a production planner would like to describe their timestamps on a single line. She has not yet asked anyone about two of them, and she would also like to tidy away a one-hour mismatch. The config profile of the Claude for Manufacturing plugin allows neither shortcut. Its `### Source clocks` table, which records each feed's timezone and skew, takes one row per data source, always. Two exports in the same folder can carry `-04:00` and `+00:00`, and a merged row would hide exactly that. A feed nobody has asked about still gets its own row, marked "not checked":

```markdown
| Quality export | America/New_York | no, naive | not checked | — |
| Planning export | America/New_York | no, naive | not checked | — |
```

The mismatch stays as well. A non-zero skew remains in the table because it is a finding, and it is not corrected away.